Within an hour is the target for noticing unexpected agent behavior on critical systems. The clock starts when the anomaly occurs and stops when a human becomes aware of it, and whether that takes minutes or days bears directly on how much damage is contained. Anthropic's guide "Zero Trust for AI Agents" sets this target and calls the metric detection speed.